A volunteer maintains a library's book-recommendation chat on the Claude API and has very little to spend on testing speed changes. Pricing the plan shows that she cannot pay for a last fresh pass over her eval.

In a measured latency search, that pass is the final re-run, and it normally supplies the reported numbers. When the budget can't reach it, she says so at the start and changes what the report claims. It gives directions with rough sizes, for example that one change seems to shorten the wait and by roughly how much.

She marks which directions are solid and which are hints. Beside each, she writes what it would cost to settle the question, so the library's board can see the price of a firm answer.